`stream.Err()` and `anthropic.MessageBatchErroredResult` cover different failures when the Anthropic Go SDK reads Claude Message Batches API results. The first reports that the `ResultsStreaming` stream itself failed, and it is checked after the `for stream.Next()` loop, with `defer stream.Close()` set beforehand. The second marks one failed request, with the API error's `Type` and `Message` at `r.Error.Error`.

```go
stream := client.Messages.Batches.ResultsStreaming(ctx, batch.ID, anthropic.MessageBatchResultsParams{})
defer stream.Close()
for stream.Next() {
    result := stream.Current()
    switch r := result.Result.AsAny().(type) {
    case anthropic.MessageBatchErroredResult:
        fmt.Printf("[%s] %s: %s\n", result.CustomID, r.Error.Error.Type, r.Error.Error.Message)
    }
}
if err := stream.Err(); err != nil {
    log.Fatal(err)
}
```